# benchmark.json and comparison.json in skill-creator, compared

The skill-creator skill in Anthropic's claude-plugins-official GitHub repository defines two result files that each set one thing against another. They differ in what produces them, what they contrast and how they express the outcome.

| | `benchmark.json` | `comparison.json` |
|---|---|---|
| Produced by | Benchmark mode | The blind comparator |
| Location | `benchmarks/<timestamp>/benchmark.json` | `<grading-dir>/comparison-N.json` |
| Sides | `with_skill` and `without_skill` | Outputs labeled A and B |
| Top-level keys | `metadata`, `runs`, `run_summary`, `notes` | `winner`, `reasoning`, `rubric`, `output_quality`, `expectation_results` |

A benchmark states its outcome statistically. Under `run_summary`, each of the two configurations has three objects, `pass_rate`, `time_seconds` and `tokens`, and each object reports a `mean` and a `stddev` (with `min` and `max` also present in the schema's example). The gap between configurations goes in `delta` as strings such as `"+0.50"`, `"+13.0"` or `"+1700"`.

A comparison instead declares a `winner` and backs it with three kinds of per-output evidence. The `rubric` rates `correctness`, `completeness` and `accuracy` under `content`, rates `organization`, `formatting` and `usability` under `structure`, and then supplies a `content_score`, a `structure_score` and an `overall_score` for A and for B. The `output_quality` object assigns each output a `score` and lists its `strengths` and `weaknesses`. Finally, `expectation_results` counts `passed` against `total`, gives a `pass_rate`, and includes `details` entries made of `text` and `passed`.

The name `pass_rate` occurs in both files with different shapes. In a benchmark's `run_summary` it is an object holding aggregate statistics, and in a comparison's `expectation_results` it is a single number for one output.